A single plan is enough to cover every MakeBox tool for GoHighLevel and every MakeBox plugin for GoHighLevel. That claim about the MakeBox plan comes from a listing in the Claude plugin marketplace, the one for AI Agents for GoHighLevel, a MakeBox plugin for reviewing, instructing, configuring and switching on GoHighLevel chat, phone and studio AI agents.